**Q: Can an MCP server put any link it likes in a URL elicitation? A plain `http://` one, say?**

A plain `http://` link is not allowed. Under Model Context Protocol proposal SEP-1036 (created 2025-07-22, status Final), only HTTPS URLs are permitted for URL mode elicitation, the mode in which a server asks the user to visit a URL in the browser. The proposal sets two further URL security requirements, both on the client. It must validate URLs to prevent Server-Side Request Forgery (SSRF) attacks, and it must clearly display the target domain to the user. Because SEP-1036 is preserved as a historical record, the current MCP specification is the place to confirm today's requirements.